Setting up Claude in the pull request review loop has two groups of requirements. The prerequisites are an updated `CLAUDE.md` file, defined subagents, and skills if the review passes are meant to enforce written policies. The infrastructure is a repository with the Claude integration installed, which is either the managed Code Review service or the claude-code-action running in your own CI, along with branch protection that requires approval from a code owner.